**Picking a Claude API authentication method by environment**

Where your code executes decides which authentication method Anthropic suggests for the Claude API. While writing and testing on your own machine, the recommended route is to sign in through Anthropic's `ant` CLI. Once that code moves into a CI pipeline, or onto a server that has an identity provider, CLI sign-in is no longer the suggested choice. For those cases, set up Workload Identity Federation.